Fatima is setting up Claude's browser access for a recruiting agency and has collected sixty site requests from her colleagues. She is tempted to approve all of them at once so that nobody has to ask twice, although no one there has yet watched Claude work on a website.

The recommended approach for Claude in Chrome, the extension that lets Claude read, click and navigate websites on users' behalf, is narrower. Owners on Team and Enterprise plans are advised to start with a more restrictive allowlist for the security of the organization's data. The allowlist is the set of sites Claude is permitted to access. Fatima could begin with the handful of sites her recruiters rely on most, then expand access over time as she becomes comfortable with the extension's behavior. The same list also governs the Claude Cowork built-in browser.